Ingrid's team at a game studio is moving from one Redis server to a Redis Cluster, and she is listing everything that needs attention before the switch. One item is the Python agent that saves its player-support chats in Redis.

That agent uses the Redis reference adapter for `SessionStore`, the transcript storage protocol in the Claude Agent SDK for Python. The adapter builds its keys from a project key and a session ID. On Redis Cluster, keys with the same `{project_key}:{session_id}` prefix should hash to the same slot, so that one session's keys stay together.

The way to get this is Redis hash tags: Ingrid wraps that shared portion of the key in `{...}` in her copy of the adapter. The step applies when using Cluster. Because the adapter is unpackaged reference code, she should revalidate the edited copy with `run_session_store_conformance`.